Automated safety classifiers at Anthropic examine Claude API traffic, including traffic that a product sends on behalf of its customers. A product that hasn't created user profiles, which identify each end customer to Anthropic, sends all of that traffic as one organization, and what one customer does can lead to enforcement against the organization as a whole. The only thing that might still mark who sent what is the free-text field `metadata.user_id`.